The Answer Seeking Question framework in the Problem Inversion Strategies reference of Anthropic's Bio-Research plugin runs through seven steps. It records the original question, the data obtained, and why that data doesn't answer the question. It then sets out what the data does show clearly and lists three questions those findings could answer. The last two steps assess which question is most interesting and decide how to reframe the paper or project.